# Briefing: The Redesigned Anthropic Console

**What was announced.** Anthropic announced a redesign of the Anthropic Console, its developer tool for working with Claude. The company described the goal as a single place where developers could build, test, and iterate on an AI deployment together with Claude and their teammates. The upgraded Console was made available to all users.

**What was added.** The upgrade brought three additions:

1. Shareable prompts, so that developers could collaborate with teammates directly in the Console.
2. Support for the Claude 3.7 Sonnet model.
3. Control over the extended thinking budget.

**Why sharing was added.** Anthropic said that several roles often have to work on the same prompt to get optimal results: developers, domain experts, product managers, and QA specialists. Before shareable prompts existed, teams copied and pasted prompts between documents or chat applications. According to Anthropic, this practice led to version control issues and knowledge silos.

**The newly supported model.** At the time of the announcement, Anthropic called Claude 3.7 Sonnet its "latest and most intelligent model to date." Claude 3.7 Sonnet can respond in two ways. It can give a near-instant answer, or it can produce extended, step-by-step thinking that is made visible to the user. The second mode is what Anthropic calls extended thinking.

**How the thinking budget works.** The budget is a cap on that step-by-step thinking. A Console user controls it by setting a maximum number of thinking tokens.